CMEK (customer-managed encryption keys) is not a prerequisite for Access Transparency, Anthropic's record of human access by its personnel. The two features are related, though, since attaching a customer-managed key can turn Access Transparency on. With CMEK in place, safety preservation of content outside the customer's key emits a separate `cmek_preserve` event. That event lands on the same Compliance API Activity Feed that carries `anthropic_access` events.